**I was under the impression the GIS Cloud MCP server only has create and delete tools, with nothing for simply looking things up. Is that so?**

No, it has read tools too. The GIS Cloud MCP server, which connects Claude to a user's GIS Cloud account, includes `get_attribute_stats`, `get_bookmark`, `get_current_user`, `get_datasource`, `get_feature` and `get_form`. They appear in the tool list on GIS Cloud's Claude marketplace page alongside the creation tools, such as `create_map`, and the deletion tools, such as `delete_layer`. The `get_` prefix makes these lookup tools easy to tell apart from the ones that write.